Mei is a freelance backend developer whose client gave her an AWS SSO profile. Long afternoons in Claude Code on Amazon Bedrock get cut short when the sign-in lapses, and she is tired of remembering the login command each time.

Claude Code can rerun the SSO sign-in for her through the `awsAuthRefresh` setting, which names a command to run once the AWS credentials are detected as expired. For a profile called `myprofile`, the Claude Code settings file contains:

```json
{
  "awsAuthRefresh": "aws sso login --profile myprofile",
  "env": {
    "AWS_PROFILE": "myprofile"
  }
}
```

The first key supplies the sign-in command, and the `env` block sets `AWS_PROFILE` so that the same profile is the active one. Mei swaps in her own profile name in both places. After expiry, an interactive session shows her the command's output, such as a URL or code, though she cannot type input to it. Claude Code then retries the request.